One row per risk and agent, sorted with high risk first, is what a finished check produces on the **Risk detection** page of the self-hosted Claude Managed Agents console. An agent with two different risks, for example, appears in two rows. You may need to wait several minutes for the check to end. Until then, the status on the page reads **Check running**.